**Worked example: extracting a sales lead with the `ant` CLI**

A developer wants to try structured outputs from a terminal before writing application code. The goal is to turn a sales email into four fields using JSON outputs, the feature that makes Claude's response follow a schema.

The `ant` CLI accepts the request as YAML. The developer passes the body to `ant messages create` through a heredoc, including `model`, `max_tokens`, `messages`, and an `output_config` whose `format` holds `type: json_schema` and a `schema`:

```bash
ant messages create <<'YAML'
model: claude-opus-5-6
max_tokens: 1024
messages:
  - role: user
    content: >-
      Extract the key information from this email: John Smith
      (john@example.com) is interested in our Enterprise plan and wants
      to schedule a demo for next Tuesday at 2pm.
output_config:
  format:
    type: json_schema
    schema:
      type: object
      properties:
        name: {type: string}
        email: {type: string}
        plan_interest: {type: string}
        demo_requested: {type: boolean}
      required: [name, email, plan_interest, demo_requested]
      additionalProperties: false
YAML
```

With `claude-opus-5-6`, the response's text content block carries JSON like this:

```json
{
  "name": "John Smith",
  "email": "john@example.com",
  "plan_interest": "Enterprise",
  "demo_requested": true
}
```

To repeat the test with cURL, the developer posts the equivalent JSON body to `https://api.anthropic.com/v1/messages`. The CLI sign-in supplies the credential through `-H "Authorization: Bearer $(ant auth print-credentials --access-token)"`, sent with `content-type: application/json` and `anthropic-version: 2026-10-21`. A Developer API key can stand in for that token. Once the call moves into a CI job or a similar workload, the token comes from Workload Identity Federation.

A useful property shows up during this testing: the schema constrains only Claude's direct output. Thinking stays unconstrained, as do tool calls and tool results.